**What goes in pom.xml for Claude? I only ever see Gradle snippets.**

Maven works fine with the Anthropic Java SDK, the library Java code uses to call the Claude API. Declare it with group `com.anthropic`, artifact `anthropic-java` and version `3.27.0`:

```xml
<dependency>
    <groupId>com.anthropic</groupId>
    <artifactId>anthropic-java</artifactId>
    <version>3.27.0</version>
</dependency>
```

These are the same coordinates a Gradle build writes as `com.anthropic:anthropic-java:3.27.0`, split into Maven's three elements. Your project needs Java 8 or later. Should you later add one of the SDK's add-on artifacts, such as the MCP helpers, give it its own `<dependency>` block and keep its version identical to the core library's.